Everything downstream of an edit is lost to the cache when a Claude API request differs from an earlier one in its leading content. The size of the edit is irrelevant, because a single altered byte is enough, and so is its location, because any point in the prefix counts. A UUID inserted in the system prompt, for example, invalidates whatever follows it. This behavior comes from how Claude API prompt caching works: it is a prefix match, and developers should treat that as its chief hazard.